A warehouse app locates labels in shelf photos, and its upload code shrinks each photo so that Claude's coordinates match the file. Last month a new camera feed skipped that code. Nothing failed, and the boxes simply drifted for days.

Resizing before upload protects coordinates only while the pipeline keeps producing correct sizes. A fresh image source can quietly bring server-side resizing back, and so can moving to a model on another resolution tier, since tiers have different image limits. The Messages API offers an optional `transformations` field on the image content block that makes this drift visible as an error. The developer adds it to each shelf photo:

```json
{
  "type": "image",
  "source": { "type": "base64", "media_type": "image/png", "data": "..." },
  "transformations": { "oversized_image": "error" }
}
```

A request in which this photo would be shrunk is now rejected.